**Questions about silence and green builds in the On-Call Kit**

Several rules in `ONCALL.md`, the on-call policy template in Anthropic's On-Call Kit, deal with cases where a lack of bad news could be mistaken for health.

*Does a silent thread make an incident stale?*
No. Stale marks an open incident that looks abandoned, and the template requires three "legs" together. The record or thread must have been quiet for the period the team chose (24h in the placeholder). The alert channels must not have named the incident during the last hour. Its specific symptom must be missing from current data.

*Does a run in progress with no failures satisfy the third leg?*
It does not. The relevant run or window has to have completed; in the template's words, "not failing yet" ≠ "passing".

*Where else does completion matter?*
In the sample paging table for a fictional webshop CI team, a long merge-queue wait is exempt during a merge wave only if the latest trunk build finished green. The accompanying note says that absence of failures counts only on a finished build and that an unfinished green one proves nothing.

*Can a finished green build still be a problem?*
Yes, if it executed fewer tests. The same sample pages when the executed-test count drops >10% against the last good build and calls that a coverage incident rather than a quiet day.

*Why does a new service get alert rules instead of a monitoring routine?*
Clever monitoring can die silently, and the template prefers coarse rules that cannot. Before launch, Claude proposes conservative starter rules modeled on the closest existing service, and a human installs them.